**We track hallucination rate as a number and "valid JSON" as pass/fail. Hallucination is listed first, so it's the headline, right?**

Not if "valid JSON" is declared binary. In an eval built with the `/claude-api build-eval` workflow, the report chooses its headline metric from the `metrics` list in `.claude/hillclimb/<flow>/_state.json` in two steps. It takes the first entry with `kind: "binary"`. Only when no entry is binary does it fall back to the first entry in the list. Your numeric metric sits in first place, but the binary JSON check is picked ahead of it.

The guidance is to list the metric you actually care about first, and to avoid letting a constant format check lead the report. Check the `kind` values as well as the order, since both decide the result.